**Q: How would the grant-rfp-writer profile for a small charity differ from one for a firm bidding on public jobs?**

The grant-rfp-writer skill in Anthropic's Small Business plugin describes two shapes of organization, each with a made-up example. The nonprofit is Riverbend Literacy Council, a four-person organization running adult reading programs. Its profile is heavy on program outcomes, 501(c)(3) status, board composition, audit and foundation relationships, and it wins with outcome data and a credible theory of change. The contractor is Okonkwo Mechanical, which bids on public-facility HVAC work. Its profile is heavy on NAICS codes, bonding capacity, past performance on comparable contracts, licensed staff and set-aside certifications, and it wins with past performance on similar-size, similar-scope jobs.